**Developer prerequisites for sign-up with Claude from a connector**

Sign-up with Claude from a connector (beta) requires several things of the developer. They need the Admin role in a Claude Console organization and a homepage on a domain that they can prove they control. They must control their authorization endpoint and login page, which holds even when a vendor hosts them. A permission screen is required too: the page where a person allows an OAuth client, such as Claude, to access their account with the developer.